Filling in a key-usage spreadsheet for a trivia-game backend, an engineer needs one row per outside role: which key, which actions, and by what route. The CloudFormation template for a customer-held Amazon S3 bucket under Claude Platform's Enterprise Frontier Safeguards (EFS) supplies the rows for three roles that handle retained data.

| Role | Statement | KMS actions |
|---|---|---|
| read | `DecryptThroughS3` | `kms:Decrypt` |
| ingest | `EncryptThroughS3` | `kms:GenerateDataKey`, `kms:Decrypt` |
| maintenance | `EncryptAndDecryptThroughS3` | `kms:GenerateDataKey`, `kms:Decrypt` |

The key column is identical for all three: `RetentionKey`, the KMS key that the stack creates to encrypt this bucket. So is the route, because each statement carries this condition:

```yaml
Condition:
  StringEquals:
    kms:ViaService: {"Fn::Sub": "s3.${AWS::Region}.${AWS::URLSuffix}"}
```

These grants work only for calls that arrive through S3 in the stack's region, not for calls made straight to KMS. The read role, which never writes, cannot generate data keys.